A Claude Desktop MDM (mobile device management) profile that holds nothing but app-behavior keys, for example `disableAutoUpdates`, can turn into the entire configuration of the device after one addition. Two sign-in settings cause this change. One is `deploymentMode` with the value `3p` (third-party setup only) or `1p` (Claude.ai sign-in only). The other is the older key that hides Claude.ai sign-in, `disableDeploymentModeChooser`.